A change management consultant is advising a client on an AI deployment, and the client wants to hear from a company doing it, in addition to the vendor. Anthropic's on-demand webinar "Deploying Claude Cowork across the Enterprise — with PayPal" includes that perspective. PayPal discusses how it is rolling Claude Cowork out across its teams, and its account has three parts: what is working, what it is watching, and how the enterprise controls have shaped its deployment plan. Those controls include role-based access, group-level spend caps, usage analytics and admin controls over connectors and tools. The featured speaker from PayPal is Jarred Keneally, Senior Director of Product Management, AI Technology. He appears alongside Anthropic's John Lopus of Applied AI and Amber Yin of Customer Success.